Lena's Windows tool for a theater company only needs to hear about people arriving and leaving a video call. She would like to write two handlers and skip the dozens of others.

The Zoom Video SDK on Windows doesn't allow that, according to the Zoom plugin in Anthropic's knowledge-work-plugins repository. Events are delivered to a delegate, a class implementing `IZoomVideoSDKDelegate`, and all of its pure virtual methods must be implemented. The plugin counts 80+ of them. Its example gives empty bodies to the callbacks that it doesn't use:

```cpp
void onSessionLeave(ZoomVideoSDKSessionLeaveReason reason) override {}
void onSessionNeedPassword(IZoomVideoSDKPasswordHandler* handler) override {}
void onUserShareStatusChanged(IZoomVideoSDKShareHelper* helper, IZoomVideoSDKUser* user, IZoomVideoSDKShareAction* action) override {}
void onCommandReceived(IZoomVideoSDKUser* sender, const zchar_t* cmd) override {}
void onCloudRecordingStatus(RecordingStatus status, IZoomVideoSDKRecordingConsentHandler* handler) override {}
```

`onSessionLeave` appears twice in the example. The version without arguments has a real body, and the overload taking a `ZoomVideoSDKSessionLeaveReason` is empty.